**Briefing: unlisted tools in the canva-creator skill**

The Small Business plugin by Anthropic, published in the GitHub repository anthropics/knowledge-work-plugins, includes a skill called canva-creator. It takes an approved content brief and runs a campaign from it: a posting calendar, an asset inventory, Canva designs for social posts, caption and email copy, and staging of social posts in HubSpot. It can also read product lists from a connected Shopify or Square storefront. A connector is the link that lets Claude work with an outside tool such as these.

*Are the named connectors the only ones allowed?* No. The skill describes them as "the tested paths, not a wall." When a business owner wants the campaign flow to use a tool that isn't connected, or one the skill doesn't list, the instructions direct Claude to offer another skill, `build-connector`.

*How does the connection get made?* As canva-creator describes it, `build-connector` looks in the connector directory first. If that doesn't provide the connection, it connects the tool through Zapier. It never hand-builds against a raw API.

*What status does the new tool have?* After the connection exists, the tool is treated like any other optional connector in canva-creator. It receives no exemption from the skill's approval gates, which are the rules that keep decisions with the owner. The skill requires explicit owner approval at every step, and its gates include staging every HubSpot post as `SCHEDULED` so that the owner controls go-live. A tool added through `build-connector` operates under those same gates.